**A late, damaged, or unwanted order placed by Claude Duet**

If a package hasn't arrived, the product came damaged or incorrect, or the buyer wants to cancel, return it or get a product refund, the fact that Claude Duet paid through Stripe's Link wallet doesn't change who to ask. These questions, along with checks on order status, belong to the store that sold the item. Purchases of this kind come from the Claude Duet research preview, available to US users on Pro and Max plans.